**Restart settings split across two places**

Nothing restarts on Anneke's test device, although she believes the automatic restart of Claude Desktop is on. In her third-party (3P) deployment, a bootstrap server, which supplies configuration to the app, returns `installedUpdateEnforcementEnabled` as `true`. An MDM (device management) profile that sets only app-behavior keys carries `installedUpdateEnforcementHours`.

That split is the cause. When an MDM profile that sets only app-behavior keys sets `installedUpdateEnforcementHours`, the device ignores `installedUpdateEnforcementEnabled` from every other source, such as a configuration file or a bootstrap server. Anneke sets `installedUpdateEnforcementEnabled` to `true` in that profile too. As a general rule, both restart keys belong in the same place as `disableAutoUpdates`, such as the same MDM profile or configuration file. The first key turns on the restart when nobody clicks **Relaunch to update**, and the second sets the waiting time.